An automation engineer writes a script that tells the Agent Battle Minecraft bot to mine logs and, without waiting, tells it to craft planks. The second request is rejected with an HTTP 409, and he wants to know why.

The bot server in anthropics/cwc-workshops runs only one action at a time. A call to `POST /action` that arrives while another action is running returns HTTP 409 with `{ok:false,error:"busy"}`. His script has to let the mining finish before it sends the craft request. The `busy` field in the `GET /state` snapshot is also available to look at.

Every request to `POST /action` has the same body shape, an action name plus its arguments, and gets one of two responses:

```jsonc
{"name": "...", "args": {...}}      // request body
{"ok":true,...}                     // success
{"ok":false,"error":"reason"}       // failure
```